If your application runs through a cloud platform and you want Enterprise Frontier Safeguards (EFS), hold off on creating user profiles until you have asked your account team. That instruction includes Claude Platform on AWS, even though its name contains "Claude Platform". The steps for covering a full application with a single user profile, known as the whole-application path, are written for Claude Platform itself.